Edits that stray beyond the gap being fixed cause two problems for a proposed policy redraft. They make the review more difficult, and they give the impression that the AI offered opinions on matters nobody asked it about. For that reason, `/regulatory-legal:policy-redraft` in Anthropic's claude-for-legal repository instructs Claude to keep its hands off any policy section the gap does not affect. The skill calls this scope discipline.